**Q: We have a free-form project tag key where people type whatever they like, and now the Claude API answers with `too_many_unlisted_tag_values`. What are my options?**

A tag key that accepts any value still has a limit on how many different values it can take that are not on its list. The error `too_many_unlisted_tag_values` (HTTP status 400) means your key has reached that limit. The Claude API's beta Project Tag Keys reference gives three ways forward:

1. Use a value the key has had before.
2. Use another tag key.
3. Have an owner switch the key to a list in claude.ai's settings, and add the value to that list.

The `details` object for this error is `BetaTooManyUnlistedTagValuesErrorDetails`.